Window cleaners for tall buildings get go or no-go advice from an app built on Claude. Its new maintainer wants to know what a healthy run looks like when a web search and a weather lookup are both involved.

An example OpenTelemetry trace of the Messages tool runner, the Anthropic SDK helper that runs custom tools, shows that pattern. Spans are the steps in the trace. Inside the first `anthropic.messages.create` server span, in order:

1. `anthropic.model_request`
2. `anthropic.tool_use web_search`, which the Claude API runs
3. a second `anthropic.model_request`, where the model asks for the custom `get_weather` tool

That ask ends the first request. The tool runner executes `get_weather`, then sends a second request containing the result. The second request's server span holds a single `anthropic.model_request`, which produces the final answer.